Diego wrote a command-line tool that drafts commit notes with Claude. His loop inspects every event that comes back and throws away everything except the words, which takes more code than the tool itself.

A `MessageStream`, the object that `client.messages.stream()` yields in the Anthropic Python SDK, has a lens called `.text_stream`. It is an iterator over just the text deltas, meaning the new pieces of text, so no filtering is needed:

```python
async for text in stream.text_stream:
    print(text, end="", flush=True)
print()
```

Iterating the stream itself is the choice when more than text matters. That loop yields events, and `event.type` tells them apart:

```python
async for event in stream:
    if event.type == "text":
        print(event.text, end="", flush=True)
    elif event.type == "content_block_stop":
        print(event.content_block)
```

For Diego's tool, the first loop is enough.